**Empty `thinking` text and serializers**

The `thinking` text of a `thinking` block is empty by default, and the block's `signature` carries the reasoning. Emptiness is therefore no sign that a block is disposable. In a preserved thinking audit of a Claude API integration, for models such as Claude Mythos 5.2, a serializer that skips a block because this text is empty is counted as filtering thinking blocks, the same as code that removes them by type.